**A run failed because a referenced resource disappeared**

If a Managed Agents deployment (beta feature of the Claude API) points to something that no longer exists, the run record from `GET /v1/deployment_runs` names the missing piece in its `error` type. A missing environment gives `environment_not_found_error`. A vault or file resource that the deployment references gives `vault_not_found_error` or `file_not_found_error`. A skill is referenced by the deployment's agent, and its absence gives `skill_not_found_error`. For a missing resource whose kind was not reported, the type is `session_resource_not_found_error`.